After an afternoon of testing a Claude Code plugin, a junior developer sees a pile of untracked, time-stamped folders in git. He asks whether they belong in his pull request.

They don't. `claude plugin eval` (Claude Code v2.1.269 or later) writes `results/<timestamp>/` inside the eval directory, `evals/` by default, for every run with at least one case. Each folder contains `aggregate-result.json`, the result document a CI script can parse, and `report.html`, a single self-contained report that opens from disk. He should add `results/` to `.gitignore`:

```text
results/
```

The location depends on the target. For a path target, the results are under the plugin, and for a plugin passed by name, they are under the current directory. To show reviewers a score, he can attach `report.html` to a CI job, since the file makes no external requests.